Claude Code was shaped in its early development by critical feedback from Notion, which acted as a design partner at that stage. This account comes from the description of a claude.com webinar about Notion's partnership with Anthropic. Viewers are told that they will learn about Notion's experience as a design partner and the feedback it gave. The webinar is called "Building with Claude Code: Inside Notion's AI development workflow."